**Which issuer value to trust**

To be sure that an identity token from Claude was issued by the expected party, your authorization server compares the token's issuer with one fixed string and requires an exact match. A verifier that uses OpenID Connect discovery can read the document at `https://identity.anthropic.com/agents/.well-known/openid-configuration`. The fixed string, which the Claude Tag console shows in the **Issuer** row when you connect an authorization server, is `https://identity.anthropic.com/agents`.